Constructors in the Anthropic SDK for Rust follow fixed rules. `new()` takes required values as `impl Into<…>`, in the spec's order. A type requiring two or more values has a `builder()` that sets each by name and no `new()`; a type whose only value is a boolean, a date or nullable also lacks `new()`. A tagged union that callers send has a function for each variant taking at most four values, no two of one type:

```rust
ContentBlockParam::text("Hi")
```

The spec's `x-stainless-rust-positional-constructor` makes exceptions. Optional values are chained setters, usually accepting an `Option` too. A sent number or boolean takes its exact type, because `true` converts into a number.